Suppose a Claude Managed Agents session should be called "Order #1234 inquiry". With the session's ID in `$SESSION_ID` and an API key in `$ANTHROPIC_API_KEY`, the shell command below sends that text as `title`, along with the version and beta headers.

```bash
curl https://api.anthropic.com/v1/sessions/$SESSION_ID \
    -H 'Content-Type: application/json' \
    -H 'anthropic-version: 2026-10-21' \
    -H 'anthropic-beta: managed-agents-2026-04-01' \
    -H "Authorization: Bearer $ANTHROPIC_API_KEY" \
    -d '{"title": "Order #1234 inquiry"}'
```

The endpoint being called is Update Session, which is in beta.